**Code review: a JavaScript eval runner for hill-climbing**

This snippet comes from a runner for the `/claude-api hillclimb` workflow, which improves a Claude-powered app over repeated eval rounds. `config`, `RATE` and the other variables are the author's own; `response` is the Claude API response.

```js
rows.push({
  prompt_id: c.id, rep, prompt: c.prompt, grade,
  model: config.model,
  usage: response.usage,
  cost_usd: RATE * response.usage.output_tokens,
  seconds: elapsed,
});
// after all cases
fs.writeFileSync("results.jsonl", rows.map(r => JSON.stringify(r)).join("\n"));
```

**Buffered write.** A crash before the last line discards the entire run. The file takes one line per case per rep, and each line should be appended the moment its case finishes.

**Model taken from config.** Read it from the response. Cost is derived from each row's `model` × `usage`, plus `judge_model` × `judge_usage` when the row has them, and that pairing is what prevents an old rate from surviving a model swap.

**Cost computed in the runner.** Delete this. The runner calculates no cost. The full report viewer derives `cost_usd` when it is on disk; otherwise the figure is worked out per row at reporting time from model prices, with cache writes at 1.25× the input price.

**Renamed latency key.** The case id tolerates `id` or `case_id`, but performance keys are read by exact name, so `seconds` must become `latency_s`.

```js
fs.appendFileSync("results.jsonl", JSON.stringify({
  prompt_id: c.id, rep, prompt: c.prompt, grade,
  model: response.model,
  usage: response.usage,
  latency_s: elapsed,
}) + "\n");
```